**Q: I'm testing Claude Code's OpenTelemetry export and waiting a minute for metrics is painful. I was going to set the interval to 10 for ten seconds. Is that right?**

Use 10000, because Claude Code's export intervals are in milliseconds. `OTEL_METRIC_EXPORT_INTERVAL` controls metrics and defaults to 60000 ms, which is the one-minute interval you're seeing. `OTEL_LOGS_EXPORT_INTERVAL` controls logs and defaults to 5000 ms, or five seconds. For a debugging session, set:

```bash
export OTEL_METRIC_EXPORT_INTERVAL=10000  # 10 seconds
export OTEL_LOGS_EXPORT_INTERVAL=5000     # 5 seconds
```

Reduced intervals are meant for debugging, so reset them for production use.